**Q: Can I get Claude Code to log what it actually sends to the API? I have telemetry on but only see token counts and costs.**

Yes, but you have to opt in. Set the `OTEL_LOG_RAW_API_BODIES` environment variable, and Claude Code logs the OpenTelemetry event `claude_code.api_request_body` (`event.name` is `"api_request_body"`) for API request attempts. The variable selects one of two modes:

```bash
# Inline mode: the body is carried in the event
export OTEL_LOG_RAW_API_BODIES=1

# File mode: replace <dir> with a directory
export OTEL_LOG_RAW_API_BODIES="file:<dir>"
```

In either mode, the event includes `model`, the model identifier from the request parameters, and `query_source`, the subsystem that issued the request, for example `"compact"`.